**Q: What arguments does `anthropic_organization_user` take?**

The `anthropic_organization_user` data source in the Anthropic Terraform provider (`anthropics/anthropic`, in public beta) has two arguments, and its schema marks both as optional. The first, `user_id`, is a String holding the ID of the User. The second, `find_one_by`, is of type Attributes: a nested set of filters, namely `email` and `roles`. When you already have the ID, a lookup can look like this:

```hcl
data "anthropic_organization_user" "example" {
  user_id = var.user_id
}
```

The data source's other fields (`added_at`, `email`, `id`, `name` and `role`) are read-only values describing the User rather than arguments that you set.